**`e.props.placement` in the Claude Code VS Code extension**

`e.props.placement` tells a Claude Code mod's `ui.render` hook where its pane sits in the VS Code extension's chat panel. The value is `'dock'` in a panel 800 pixels or wider, where panes dock beside the conversation and `e.viewport.isFullscreen` is `true`. It is `'inline'` in a narrower panel, where panes draw above the prompt box and show 12 rows before scrolling.

```javascript
on('ui.render', { component: 'Pane' }, async ($, e, next) => {
  if (e.requestId !== 'hello-tabs') return next(e)
  const { Text } = $.ui.resolve(e)
  return Text({ children: [e.props.placement === 'dock' ? 'Docked' : 'Inline'] })
})
```